**I've embedded my document chunks. I figured the user's question just gets sent to the vector database as plain text. Correct?**

It gets embedded first. In a retrieval-augmented generation (RAG) pipeline for Claude, the user's query runs through the same embedding model that you used for the document chunks, and the result is normalized (scaled to a magnitude of 1.0) just as the chunk embeddings were.

Take an imaginary model that returns two numbers, a medical score and a software engineering score. A question about what the software engineering department did this year is embedded as `[0.1, 0.89]`, which normalizes to `[0.112, 0.993]`. You then ask the vector database for the stored embedding closest to this query embedding, and it returns the most similar one, here the software engineering chunk.